# The life of one CAISey thread, call by call

A read of CAIS in Anthropic's Claude for Financial Advisors plugin asks CAISey, CAIS's assistant, about a client's alternative investments through the `ask_caisey` tool. This sequence follows the longest path that the plugin's file `providers/cais/ask-caisey.md` describes for a household question, which is three calls.

**Before the first call.** Claude may have been handed a session ID in its dispatch, or tools such as `list_caisey_sessions`. The rules put earlier threads off limits: none is listed, read back or continued, and no session ID seen anywhere else is used.

**Call one: the question.** It goes out without a `session_id`, which opens a thread belonging to this read. The opening answer returns the `session_id` that every later call in the read uses. Calls on a thread go one at a time, each only after the previous one has answered.

**Call two: the household reply, if needed.** When CAISey lists households and asks which is meant, and exactly one matches the household Claude was handed, Claude replies once with that name as CAISey listed it and adds nothing. CAISey then answers the original question. According to the file, this is not resolving identity; it only points CAISey to the record that carries the name.

**Call three: the follow-up.** The household reply does not use up the follow-up, so once CAISey has answered, Claude may ask once more for the fields left unstated.

**After an answer.** CAISey may close with a question of its own, offering more detail or another search. Claude is told to leave it unanswered, because the which-household question is the only one a read replies to.